Listing the field names of entities is the job named by `entities_list_entity_field_names`. Field options are listed with `entities_list_field_options` and managed with `entities_manage_field_options`, and portals are listed with `entities_list_portals`. These four field and portal tools are among the 24 that the Claude marketplace shows for the Productboard connector, which links Claude to the Productboard product management platform.